`/plugin-name:skill-name` is the form for invoking a plugin skill in the Claude Agent SDK. Skills from plugins are automatically namespaced with the plugin's name to avoid conflicts, so when one doesn't work, confirm that the prompt includes this prefix. This TypeScript call runs the `greet` skill from `my-plugin`:

```typescript
import { query } from "@anthropic-ai/claude-agent-sdk";

for await (const message of query({
  prompt: "/my-plugin:greet",
  options: { plugins: [{ type: "local", path: "./my-plugin" }] }
})) {
  if (message.type === "assistant") {
    console.log(message.message.content);
  }
}
```